`@Claude` is the handle that people tag in a team's Slack channels when their organization uses Claude Tag. The handle represents the organization's shared identity, with access that admins have configured, and any member of the channel can tag it into a thread. Claude Tag, the Slack integration that runs this handle, is available on Team and Enterprise plans.